**Q: Silly question maybe, but what's an "MTok"? Claude's rates are all written like "$5 / MTok" and I can't tell what currency that is either.**

MTok stands for million tokens, so $5 / MTok means that you pay $5 for every million tokens. The currency is US dollars: Anthropic states all Claude Platform prices in USD.

To cost a smaller amount, divide the token count by one million and multiply by the rate. Claude Opus 5 charges $5 / MTok for base input, so 200,000 base input tokens cost 0.2 × $5 = $1. Output tokens have their own per-MTok rate, which is $25 on Claude Opus 5.

For the most current figures, check the Claude pricing page at claude.com/pricing.